Sending an invite for an admin, raising a member to admin, altering an existing admin and removing one all fall under a tighter rule in the Admin API than the `org:admin` scope alone. A Claude Console organization accepts these operations from only some credentials. An access token issued through a federation rule illustrates the gap: it may hold `org:admin`, yet it cannot perform any of them. The Admin API calls this group of operations managing admins.